An enablement trainer is writing a one-page guide for new hires and worries that they will have to memorize a list of commands before Claude can help them. With the Common Room plugin, they don't: its skills are triggered conversationally. A rep describes what they want, and Claude loads the right skill automatically.

The trainer can list all ten skills: `account-research`, `contact-research`, `call-prep`, `compose-outreach`, `prospect`, `watchlist`, `contact-actions`, `manager-report`, `roi-attribution` and `weekly-prep-brief`. Sample phrases make the guide more useful than the names alone. Asking "which of our champions changed jobs" brings up `watchlist`, while "prep me for a 1:1 with [rep]" brings up `manager-report`. "Draft outreach to [person]" leads to `compose-outreach`, and "build a prospect list" leads to `prospect`.